`rbac`, seen in Admin API paths such as `/v1/organizations/rbac_groups` and in scopes such as `read:rbac_groups`, stands for role-based access control. In Claude Enterprise, groups put it into practice by connecting members to custom roles. Each group also records its origin in `source_type`: `direct` when it was created in claude.ai, `scim` when the identity provider provisioned it.